**`output_config[:format]` with a model class in Anthropic Ruby SDK 2.21.0**

`output_config[:format]` is where a request in the Anthropic Ruby SDK (anthropic-sdk-ruby) can take a model class that describes the output schema. Version 2.21.0, released 2026-12-14, made the schema sent for that class exactly what `Model.to_json_schema` returns. The same rule applied to a class given as the deprecated `output_format`. A class that overrides `to_json_schema` had its result sent as returned.

```ruby
output_config = {format: Model}  # Model stands for your model class
Model.to_json_schema             # exactly the schema that 2.21.0 sends
```